A description of the screenshot is what someone working in Claude or Claude Code currently gets back when requesting a Figma screenshot through the Figma connector. The Claude marketplace listing flags this as a present limitation in those two products and links to Figma's developer terms with it. The tool affected is `get_screenshot`, part of the Figma MCP server.